**Shift handover: a Docker Compose redeploy in progress**

*System: self-hosted Claude Managed Agents on Docker Compose. Task: redeploy the old release, meaning the one that ran before the upgrade, against the migrated database.*

**State at handover.** We are inside the outage, which a redeploy causes on Docker Compose and on Kubernetes alike. I stopped the clients first and let the running sessions finish where they could. After that, I stopped the two workers that we had started ourselves. The Compose terminal is prepared, and step 1 of the four swap steps is done:

```bash
unset CMA_SANDBOX_WORKSPACE_KEEP
```

**Step 2 is running now.** Idle sandboxes need time to save their memory store files before anything stops them. The wait is the `CMA_SANDBOX_MAX_IDLE` value in the new release's `.env` plus 1 minute. We never changed that setting, so the default wait of 2 minutes applies. Do not stop the sandboxes early.

**Step 3 is yours.** In the new Compose directory, stop the sandboxes and then the rest of the stack:

```bash
docker compose stop sandbox
docker compose down
```

**Step 4 follows.** Move to the old Compose directory and start the stack. The command waits until the server is ready.

```bash
docker compose up --build -d
```

**If step 4 fails,** run `docker compose logs` before trying anything else. Look for the text `cannot downgrade`. That message ends the redeploy, and the rollback continues by restoring a database backup. An old release that refuses the database leaves it unchanged, so the restore is still available.